Optional properties, meaning those left out of a schema's `required` list, have no dependable position in a JSON output from Claude structured outputs. With most schemas, they can appear at any point in the object. Strict tool use goes further: every property in the input of a tool with `strict: true` can come in any order. Consumers should therefore read values by key. Some rules for structured outputs differ on Claude 5.5 and earlier models.